Marcus runs a shipment-tracking integration whose upstream service sometimes hangs. He wants a request to stop when the client gives up on the call, and also when the service simply takes too long.

The MCP TypeScript SDK v2 example server in Anthropic's mcp-builder skill (anthropics/skills repository) handles both cases with one combined abort signal. Each tool handler receives a context argument, `ctx`, and passes `ctx.mcpReq.signal` into its request helper:

```typescript
const raw = await apiRequest<unknown>("users/search", { q: query, limit, offset }, ctx.mcpReq.signal);
```

Inside the helper, `fetch` gets that signal merged with a timer:

```typescript
signal: AbortSignal.any([signal, AbortSignal.timeout(30_000)])
```

The request aborts on whichever comes first: the client cancelling the call, or 30 seconds passing. In SDK v1 the handler's cancellation signal was `extra.signal`; in v2 it is `ctx.mcpReq.signal`.